The founder of a small developer tools company has customers on many programming languages, frameworks and toolchains. He fears that supporting all of them in one automated assistant would bury his team in integration work.

Michael Webster, Principal Engineer at CircleCI, spoke about that obstacle in building Chunk, CircleCI's autonomous CI/CD maintenance agent. "We could not have built Chunk without the Claude Agent SDK," he said. The SDK is a collection of tools that helps developers build agents on top of Claude Code. Webster explained: "If we had tried to do this three years ago, the amount of work to support all the language variations, framework integrations, and toolchain connections would have been prohibitive." He also said, "Claude allowed us to bring Chunk to market faster than we would have otherwise."